# Questions and Answers About Session Management in Claude

**What gap does the feature fill?**
Before session management existed, a Claude user had no way to see which sessions were active on the account. Now the user can see all the devices and locations where the account is logged in, notice unfamiliar sessions that might point to unauthorized access, and revoke access by terminating the suspicious ones. Termination logs a device out of the Claude account, though not out of Claude Code.

**Where is the list?**
Start from the profile icon in the bottom-left corner, navigate to Settings > Account, and scroll to the Active sessions area.

**My settings have no "Active sessions" heading. Why?**
The updated Settings layout uses different labels for two items:

| Label | Label in the updated Settings layout |
|---|---|
| Active sessions | Where you're logged in |
| Updated | Last active |

**What does each entry tell me?**
An entry shows the device and browser, the location, and the time the session was last updated. The session in use right now also displays a badge marking it as current.

**Does "Last active" always mean someone used the device then?**
No. Whether it is labeled Updated or Last active, the field shows when the session was last used or when it was modified by a policy change. Either event can account for the value displayed.